`usage` in a Messages API response reports the token consumption of a PDF request to Claude, split into `input_tokens` and `output_tokens`. The analysis itself is elsewhere, in `content`, as text blocks. This excerpt comes from a sample response by `claude-opus-5-6`, with the text shortened:

```json
{
  "content": [
    {
      "type": "text",
      "text": "This document is an addendum to the Claude 3 model card..."
    }
  ],
  "stop_reason": "end_turn",
  "usage": {
    "input_tokens": 45000,
    "output_tokens": 300
  }
}
```

The token counts belong to that one sample request.